`anthropic:unknown` is the text at the start of certain `tags.claude_apps` values (chat and session tags) in reports from the Usage and Cost Analytics API on Claude Platform (beta, header `analytics-usage-cost-2026-08-24`). It appears when a member's Claude app sends a value that matches none of the tag's values. To learn who can supply the right value, filter by the text shown in the row and group by `actor` in place of the tag.